**Checks before adding the `sts.googleapis.com` ingress rule for Claude Tag**

The VPC Service Controls ingress rule for `sts.googleapis.com` lets a Claude Tag Google Cloud identity connection exchange Claude's token inside a perimeter, and it must allow any identity. Make two checks before you add it. First, confirm that Claude's workload identity provider has its attribute condition, the setting that decides which tokens the provider accepts. Second, review every other provider in the same project and confirm that each one accepts only tokens you trust.